# Upgrade Checklist: Adding Thinking Clearing to an Existing Agent

This checklist is for a Python SDK application on Claude Opus 5.6 that already uses tool result clearing (`clear_tool_uses_20250919`) and now wants thinking block clearing (`clear_thinking_20251015`) too. Both are strategies of context editing, the beta Claude API feature that trims conversation history server-side, and they can run in the same request.

**Insert the new edit at the front.** Appending it to the existing list produces the wrong order. With multiple strategies, `clear_thinking_20251015` has to come first in `edits`.

**Keep the beta value.** The same `context-management-2025-06-27` entry in `betas` covers both strategies.

**Compare against the finished request.**

```python
response = client.beta.messages.create(
    model="claude-opus-5-6",
    max_tokens=16000,
    messages=[{"role": "user", "content": "Search for news on fusion energy and summarize it."}],
    tools=[{"type": "web_search_20250305", "name": "web_search", "max_uses": 5}],
    betas=["context-management-2025-06-27"],
    context_management={
        "edits": [
            {
                "type": "clear_thinking_20251015",
                "keep": {"type": "thinking_turns", "value": 2},
            },
            {
                "type": "clear_tool_uses_20250919",
                "trigger": {"type": "input_tokens", "value": 50000},
                "keep": {"type": "tool_uses", "value": 5},
            },
        ]
    },
)
print(response)
```

**Confirm the effect.** The response includes a `context_management` field whose `applied_edits` array shows which edits were applied and how much content and how many input tokens they cleared. Run a long conversation through the new configuration and look for an entry of each `type`.

**Check the streaming path separately.** A streamed response delivers `context_management.applied_edits` in its final `message_delta` event, so monitoring code for streams must read it there.

**Revisit caching.** Clearing thinking blocks invalidates the prompt cache at the point where the clearing occurs, whereas kept blocks preserve it. Choose the thinking `keep` value according to whether cache performance or context window space matters more.